Hannah added a line to her shell profile so that the MCP Inspector always opens her project's server list. Since then, `mcp-inspector node build/index.js` is rejected, while the same target works with `--cli`.

The line exports `MCP_CATALOG_PATH`, the fallback for `--catalog`, which names the Inspector's writable server list. The web, CLI and TUI clients read it, as does the experimental `mcpdo` connection client. Every client ignores it when `--config` (a read-only session file) is given.

The clients differ on ad-hoc targets, meaning a single server named directly by command or URL. The CLI honors the variable only when no ad-hoc target is given, so one-off invocations still run. The web client and TUI apply it regardless and reject the combination. Hannah can drop it for one launch:

```bash
env -u MCP_CATALOG_PATH mcp-inspector node build/index.js
```